**Migration considerations for current Claude models**

The migration considerations are seven changes to review when moving from earlier Claude generations to current models:

1. Be specific about the behavior you want.
2. Frame instructions with modifiers that ask for quality and detail.
3. Request features such as animations explicitly.
4. Update the thinking configuration to adaptive thinking with effort (Claude 4.6 and later).
5. Move away from prefilled responses on the last assistant turn, unsupported starting with Claude 4.6 models and Claude Mythos Preview.
6. Reduce anti-laziness prompting, which Claude 4.6 models might overtrigger on.
7. Pass thinking blocks back unchanged and keep history append-only.